**`duration_ms` in `PostToolUseFailure` input**

`duration_ms` is an optional field in the input of Claude Code's `PostToolUseFailure` hook, the event for tools that fail after starting to execute. It holds the tool's execution time in milliseconds, for example `"duration_ms": 4187` for a failed `npm test` command. Time spent in permission prompts is excluded from the figure, and so is time spent in `PreToolUse` hooks.